Product manufacturer is the sixth EU AI Act role listed in the ai-inventory skill of Anthropic's ai-governance-legal plugin (claude-for-legal repository). The skill's test covers an organization that puts a general-purpose AI system, or another AI system, into a product under its own name or trademark. Such an organization is, in the skill's words, "Treated as provider for the product." As with the other roles, the lawyer verifies the recorded basis against current AI Act text.